Kenji writes hooks for his team's Claude Code setup. Their test runner prints very long output, and he wants a hook to swap in a trimmed version. His earlier hook managed this only for tools from MCP servers.

The relevant hook type is PostToolUse, and the field is `hookSpecificOutput.updatedToolOutput`, which lets a hook replace a tool's output. That replacement used to be MCP-only. Since Claude Code 2.1.121, PostToolUse hooks can replace tool output for all tools through the same field.

On 2.1.121 or later, Kenji has his PostToolUse hook supply the trimmed text in `hookSpecificOutput.updatedToolOutput`, and it applies whether or not the tool comes from an MCP server.